To map a competitive landscape and market positioning with Claude for Financial Services, a user types `/competitive-analysis`, which runs the skill of the same name. A team that wants guidance on writing a new skill, meaning a file of domain expertise, conventions and step-by-step methods, has a different resource: skill-creator, which has no slash command. Anthropic places both in financial-analysis, the core vertical plugin of the repository.